**Layout of a Claude Tag skills repository**

A Claude Tag skills repository is a GitHub repository arranged as a Claude Code plugin marketplace. Its root holds a `.claude-plugin/marketplace.json` file that lists each plugin, and each plugin has its own folder. A plugin bundles one or more skills. The repository has to be private or internal. A public repository can't be selected when the marketplace is registered, so it must first be forked into a private one.